An application that runs tools for the Claude API may need to trace a request back to the running script that issued it. With programmatic tool calling, where Claude invokes tools from code and the tool version is `code_execution_20260120` or newer, each such request arrives as a `tool_use` block. Besides `id`, `name` and `input`, it carries one more field:

```json
"caller": {
  "type": "code_execution_20260120",
  "tool_id": "srvtoolu_xyz789"
}
```

The value `srvtoolu_xyz789` is the ID of the code execution behind the request. The link back to the script is therefore `caller.tool_id`.